Refusal handling code for the Claude Messages API doesn't need a per-model check to learn what caused a refusal. Whichever model served the request, a response with `stop_reason: "refusal"` also names the policy category that triggered it. An application that works with several Claude models can therefore read the category from the same place each time, which is the response's `stop_details` object.